A first-year teacher has no test data at all, only a memory of how his class reacted during a multiplication lesson. After Claude delivers a tiered plan and asks where students got stuck, he considers skipping the question because he has nothing formal to offer.

He should answer. The math reference of the `k12-lesson-differentiation` skill, from anthropics/k12-teacher-skills, calls this formative-assessment follow-up the highest-stakes follow-up of any subject. Its reasoning is that in math, such data can change which type of scaffold is appropriate, conceptual or procedural, instead of merely refining an approach already chosen.

Informal observation counts too. The reference gives the example "they froze when I showed them the area model" and describes that kind of remark as useful signal for targeting the prerequisite warm-up. His recollection of one confused moment is the sort of input the question is after.